**More models to inherit from, fewer to hand off to**

A team whose conversations pass between Claude models gains one thing and loses another by replacing Claude Sonnet 5.5 with Claude Sonnet 5.6. The gain is that reasoning from Claude Opus 5 and Claude Opus 5.5, unreadable to the older Sonnet, now survives the handoff. The loss is that Claude Opus 5.6 becomes the only other model to receive the Sonnet model's reasoning, where Claude Sonnet 5.5 had several. Both effects come from the carryover rules for thinking blocks.